A bakery owner notices that wholesale revenue has slipped, yet her reviews look fine and nobody has written in angry. She wants to know who she is losing, and reading comments tells her nothing.

Anthropic's Small Business plugin, published in the GitHub repository anthropics/knowledge-work-plugins, addresses this in its review-reputation skill. A reference file there, `churn-signals.md`, covers quiet customers and win-backs. Its starting premise is blunt: "Most customers do not complain before they leave. They just stop." Finding them is therefore treated as a data job, not a sentiment job.

For the baker, that means looking at order history instead of tone. The file has Claude measure how long each café has gone without ordering against that café's own usual interval, rank the lapsed accounts by past value, and draft win-back messages for her approval.